Kenji runs developer tooling for a retailer whose engineers use Claude Code through Amazon Bedrock. A colleague on a personal laptop says the tool now picks up the team's shared instructions file, but on the company machines, which run Claude Code 2.1.278, it doesn't seem to. Kenji wants to know which release he needs to roll out.

The feature in question is Claude Code reading AGENTS.md in a project that has no CLAUDE.md, and it has two version thresholds. In general it requires Claude Code 2.1.277 or later. Some setups need 2.1.281 or later, and Anthropic names Amazon Bedrock and running with telemetry off as examples.

Because Kenji's engineers work on Amazon Bedrock, 2.1.278 is below their minimum. He should move them to 2.1.281 or a later release. Anyone who has turned telemetry off needs that same higher version.